**How to work through a review case with Anthropic's beta Compliance API**

Review cases in the Claude Platform's beta Compliance API move in one direction, from open to closed. Three endpoints cover the path from finding a case to answering it.

1. **Find the case.** Call List Review Cases. The result spans every organization that your API key can reach, not just one, and the default order puts the most recent cases at the top. Closed cases are included alongside open ones unless you set `status`, so an unfiltered list can contain cases that are already closed.

```
GET /v1/compliance/review/cases
```

2. **Read it.** Get Review Case returns a single case. Put the case's ID in the path in place of `{case_id}`.

```
GET /v1/compliance/review/cases/{case_id}
```

3. **Send your conclusion.** Respond to Review Case is a POST to the same case path with `/respond` appended. It delivers your conclusion on that case.

```
POST /v1/compliance/review/cases/{case_id}/respond
```

The third step differs from the first two. Listing and reading are GET requests that retrieve cases, while responding changes the case: a response closes it, and a closed case can't be reopened. For that reason, read the case with Get Review Case and settle your conclusion before you send the POST, since there is no way to return the case to an open state afterward.